From Claude Code v2.1.205, each row in agent view summarized its background session with the session's own one-line report. That report took the place of a raw tool invocation or a progress count for parallel work items. The progress count, written in the form `done/total`, had been introduced in v2.1.161, alongside a peek panel change that named whichever parallel work item had been running longest. Agent view is in research preview and opens with `claude agents`.